**Q: I installed Claude Code, but typing `claude` gives me "command not found: claude". Did the install fail?**

Not necessarily. `command not found: claude` and its counterpart `'claude' is not recognized` are PATH problems. PATH is the list of directories your shell searches for programs, so the fix is to correct it.

Two related symptoms are solved by adding the Claude Code install directory to your PATH. One is the message `Native installation exists but ... is not in your PATH`. The other is a PowerShell installer that completes while `claude` still isn't found or shows an old version. In the PowerShell case, open a new terminal after you add the directory.

One Windows exception exists: if `'claude' is not recognized` appears right after an update, restore `claude.exe` from its backup.